**Q: I get the output side of non-promptable guardrails for Claude apps. What's on the instruction side? I'd like to know how many things I'm dealing with.**

Two guardrails limit instructions in a non-promptable offering built on Claude. The first is to write every instruction yourself. End customers don't get to change the system prompt, choose Claude's tools, or add "custom instructions," not even as an option. The second is to protect against hidden instructions, which files, transcripts, and web pages can carry. For that, follow Anthropic's guidance on indirect prompt injection and connect only the tools and data the task needs. The first guardrail covers instructions that customers would give openly, and the second covers instructions arriving inside content that Claude reads.